Two different dates matter when reading results from `GET /v1/compliance/organizations/{org_uuid}/users` in the Claude Compliance API. The organization join date determines the order of the members, earliest first. The moment the user account was created is what appears on each member object, as a date-time string like `2025-03-12T18:22:41.123456Z`. That account creation timestamp is the `created_at` field.